fakechat is a Claude Code plugin, distributed through the `claude-plugins-official` marketplace, that supplies a simple browser UI for testing the channel contract with no external service involved. A developer opens the page and types a message, which goes to their Claude Code session. The assistant's reply then comes back to the same page and appears in-thread.